Restricting a machine to particular API providers became possible through managed settings in version 2.1.285 of Claude Code. The choices span eight options: a Cloud gateway, Claude Platform on AWS, Foundry, Vertex AI, Mantle, Bedrock, a custom endpoint, or the Anthropic API. The managed setting that imposes this limit is called `allowedProviders`.